**Q: Quick check: do the Zoom Video SDK tokens in the Zoom plugin's Next.js samples expire after two hours?**

They do, counted from `iat`. The Zoom plugin, a partner-built Claude plugin in Anthropic's knowledge-work-plugins repository, sets the JWT's two time claims like this in its Next.js examples:

```typescript
const iat = Math.floor(Date.now() / 1000) - 30;
const exp = iat + 60 * 60 * 2; // 2 hours
```

`iat`, the issued-at time, is the current Unix time in seconds minus 30, so it sits half a minute before the moment of signing. `exp`, the expiry time, adds `60 * 60 * 2` seconds to that value. Because `exp` is computed from the backdated `iat`, the two-hour window starts 30 seconds in the past. The App Router and Pages Router examples use the same calculation.